**Q: Odd one. Claude answers me in our Slack channel but ignores or refuses my coworker in the very same channel. How do we figure out why?**

Have your coworker mention `@Claude` themselves and copy the exact text of any reply, because with Claude Tag that reply is the diagnosis.

- **A message about permissions or access** means your organization restricts who can use Claude through the member access setting. Raise that setting with your Claude admin, who manages the organization's Claude account at claude.ai.
- **A message about guests** points to a separate, guest-related issue.
- **No reaction and no reply at all** is unusual when Claude works for you in that channel. Send your Claude admin the exact channel and person.